**My mental model is that Anthropic SDK middleware wraps the whole API call, retries included, and fires once. Have I got the layering right?**

The layering is the other way around: the retry loop is outside and the middleware chain is inside it. Your code calls the SDK, the SDK starts an attempt, and that attempt travels through each middleware to the HTTP client and back. When the SDK retries automatically, the new attempt passes through every middleware again.

In practice, a logging middleware writes one set of entries per attempt, and a timing middleware produces one measurement per attempt. An API call that takes three attempts is logged or timed three times. Your code receives the result only after the last attempt.